**The `cma-dispatcher` sweep**

`cma-dispatcher` gives each session of a CMA environment its own sandbox pod on Kubernetes. Its sweep runs every sweep interval and asks the API about the session behind each managed claim, the object that holds a session's sandbox. Two answers make it delete the claim, running pod included: `terminated`, or a 404 `not_found_error` whose message is `Session not found: <id>`. Every other answer keeps the claim. That covers a rejected key, an outage and any other 404, such as a page from a proxy in front of the API or the API's answer to an organization without the beta.